**Asked Claude Tag to fix a bug. How do I tell how far along it is?**

Look at Claude's first reply in the thread. When Claude Tag, the @Claude in your channel, is asked to reproduce and fix a reported bug, it opens with a checklist and keeps updating that checklist as the work moves forward. You or anyone else on the team can check in on the thread and see its progress there. Once Claude finishes, it posts a message in the thread. If the progress shows an approach you disagree with, reply in the thread and ask for a different one.